`oauth_dcr`, `oauth_cimd`, and `none` are the three authentication types that Claude supports by default for remote MCP servers. `oauth_dcr` is OAuth 2.0 with Dynamic Client Registration, defined in RFC 7591. `oauth_cimd` is OAuth 2.0 with a Client ID Metadata Document. `none` means no authentication, an authless server that accepts requests from anyone who has its URL. To leave some tools open while requiring sign-in for others, Claude offers lazy authentication.